Every week begins the same way for Omar, who owns a plumbing supply business: he opens several programs to find out how much money is on hand, who has not paid and what deserves attention first.

Claude for Small Business has a workflow that gathers this on one page. Omar can ask "give me my Monday brief" or run:

```
/monday-brief
```

The page shows five things: the cash position, last week's sales against the week before, what moved in the pipeline, which invoices are overdue, and the three things that need the owner that week. Anthropic describes it as being ready before the owner has opened a spreadsheet, which replaces Omar's round of separate lookups with a single read.